The data handling entry for Claude's effort parameter names a single applicable endpoint: `/v1/messages` with `effort`. Effort controls how many tokens Claude uses in a response, and a Messages API request sets it with `output_config.effort`. For that endpoint, two statuses are given. HIPAA is eligible, and zero data retention is eligible with restrictions that apply to Covered Models. No second endpoint appears alongside it.